Starting a later Claude Code release through a launcher on an SSH host became acceptable in third-party deployments of Claude Desktop on 2026-12-04, under two limits. The release had to be within 30 patches, and the launcher had to forward every argument along with the environment. Version v18.35363.2 made this change to the version check for the host's `processWrapper`.